**I listed 12 `filesRead` patterns and now the plugin won't install. I thought extras were just dropped?**

They aren't dropped. In a Claude Code `marketplace.json`, each recognized field in a plugin's `relevance` block (the settings that control when the plugin is suggested) has a limit, and `filesRead` allows 10 patterns of 256 characters each. A recognized field whose value exceeds its limit invalidates the entire plugin entry. Users can't install that plugin from the marketplace until you fix it.

Trim the list to 10 patterns or fewer. Before publishing, run `claude plugin validate`, which reports the same limits.